**Listing Zoom Phone voicemails: user versus account**

Retrieving the voicemails of a whole account through the Zoom Phone API takes a suffixed OAuth scope, either `phone:read:list_voicemails:admin` or `phone:read:list_voicemails:master`. That is how the Zoom plugin's granular scopes reference (`granular-scopes.md`, in Anthropic's knowledge-work-plugins repository) lists the endpoint "Get account voicemails". Fetching one user's voicemails has a third option, because the plain `phone:read:list_voicemails` is listed alongside both suffixed forms. The endpoint with all three choices is named "Get user's voicemails".